# Code review: a draft Claude Code managed settings file

A platform engineer submitted this draft of managed settings, the Claude Code policy deployed by mobile device management (MDM) or the admin console. Its hook, a script that runs before Claude acts, is meant to gate every MCP `release` tool.

```json
{
  "sandbox": { "enabled": true },
  "hooks": {
    "PreToolUse": [
      {
        "matcher": "^mcp__.*__release$",
        "hooks": [
          { "type": "command",
            "command": "${CLAUDE_PROJECT_DIR}/.claude/hooks/release-gate.sh",
            "args": [] }
        ]
      }
    ]
  }
}
```

**Comment 1: the script path.** `${CLAUDE_PROJECT_DIR}` points at the engineer's own checkout, where they could rewrite the script to allow every call. Use an absolute path in a folder that only an administrator can write to.

**Comment 2: failure handling.** Add `"onFailure": "block"`. Claude Code then blocks the release when the script can't start, times out, or exits with an unexpected code. The key needs Claude Code 2.1.295 or later.

**Comment 3: sandboxed commands and prompts.** Set `autoAllowBashIfSandboxed` to `false`. Sandboxed commands then pass through the regular permission flow, where the allow rules and the permission mode decide whether Claude Code asks first. The default differs between Claude Code versions, and a repository's settings could change the value if the policy leaves it unset.

**Comment 4: bypass mode.** Add `disableBypassPermissionsMode` within `permissions`, so that nobody can enter `bypassPermissions` mode.

The revised file:

```json
{
  "permissions": { "disableBypassPermissionsMode": "disable" },
  "sandbox": { "enabled": true, "autoAllowBashIfSandboxed": false },
  "hooks": {
    "PreToolUse": [
      {
        "matcher": "^mcp__.*__release$",
        "hooks": [
          { "type": "command",
            "command": "/opt/example-corp/claude-hooks/release-gate.sh",
            "args": [],
            "onFailure": "block" }
        ]
      }
    ]
  }
}
```